Loud in CI, quiet for guests: that is what a ski resort's concierge team wants when Claude's earlier reasoning no longer matches a shortened chat. Their bot runs on Claude Fable 5.1, which applies a prefix check, comparing each resent thinking block with the conversation that produced it.

One Claude API field covers both needs. With `thinking.block_binding.prefix_mismatch_behavior` at `"error"`, a failing block makes the request return a 400, so a test catches it. With `"drop_block"`, the API drops the block and the request succeeds.

```python
BETAS = ["compact-2026-09-04", "thinking-binding-controls-2026-08-01"]
THINKING = {
    "type": "adaptive",
    "block_binding": {"prefix_mismatch_behavior": "error"},  # "drop_block" in production
}
```

The field requires the `thinking-binding-controls-2026-08-01` beta header, which accompanies `compact-2026-09-04` when compacting. On Claude Sonnet 5.5 and Claude Haiku 5.5, `block_binding` functions only with adaptive thinking.